When a pharmacy or financial-services experience already has a dedicated agent with its own compliance surface, a commerce team must decide who owns the conversation. Under delegation the orchestrator stays in charge and the domain agent is bounced in and out within one turn, which degrades on every exchange. The alternative makes the domain agent the user's counterpart, running its own loop with the user until the task finishes. Anthropic's September 2, 2026 commerce agents guide calls that alternative a hand-off and says it can be the right move.